Priya runs a small translation agency and has written instructions that teach an agent her house style. She also keeps a glossary, some sample letters and a folder she named `clients/`, and she worries that a packaged skill will be rejected unless every file sits in an officially named place. The Agent Skills format does not work that way. A skill is a directory, and the only file it must contain is `SKILL.md`, which holds the metadata and instructions. Beyond that file, the directory may hold any files and directories she likes. The names `scripts/`, `references/` and `assets/` are recommended conventions for executable code, documentation and static resources, and all three are optional. Priya can keep `clients/` where it is, move the sample letters to `assets/` if that seems tidier, or create none of the three.